**How the Arcjet plugin guards agent tools in Go and in Python**

Authorizing agent tool calls is one of four capabilities that Arcjet's Claude marketplace listing claims, alongside detecting prompt injection, redacting sensitive data, and blocking bots and abuse. Two skills in the Arcjet plugin bring Arcjet Guard, Arcjet's protection for tool calls and other non-HTTP code, into a specific agent framework.

*For Go.* The skill integrate-arcjet-guard-agent-framework-go targets Microsoft Agent Framework for Go, found at github.com/microsoft/agent-framework-go. Its method is to wrap a functool or an MCP (Model Context Protocol) tool with `GuardTool`, and it also guards every tool an agent can see.

*For Python.* The skill integrate-arcjet-guard-claude-agent-sdk-py targets the Python Claude Agent SDK, and it uses two mechanisms:

1. Tools that the developer authored with `@tool` are wrapped with `guard_tool`.
2. `guard_hooks` handles `UserPromptSubmit` for inbound input, plus `PreToolUse` on built-in and MCP tools that are not wrapped.

MCP tools are therefore treated differently in the two integrations. The Go skill wraps them with `GuardTool`, while the Python skill covers unwrapped ones through `PreToolUse` in `guard_hooks`.

A third skill also mentions Arcjet Guard but should not be chosen. The add-guard-protection skill adds Arcjet Guard protection to AI agent tool calls, background jobs, queue workers and other non-HTTP code paths, and it is deprecated. The listing says to use the `arcjet` skill instead.